A request assembled by a caller of the Anthropic SDK for Ruby is not supposed to have parts of it validated, reordered, filled with defaults or dropped by SDK code. Nor should the client duplicate a validation that the API performs itself. A reviewer who finds either pattern in a change reports it as Important, following the instructions in the REVIEW.md file of anthropics/anthropic-sdk-ruby.